**Q: I assumed the Tahoe Lead Removal Project won by publicly shaming AT&T over the cables. Is that how it went?**

It went the other way. Anthropic's case study says the project chose collaboration over confrontation. Its mission statement read: "We don't blame AT&T, and they are not a villain in this situation." The statement added that reviewing the old Bell Labs Technical Journals gave the group "a deep respect for the incredible technological innovation these cables represented at the time." Instead of attacking past decisions, the team presented removing the lead cables from Lake Tahoe as completing a technological transition that began decades ago.